AWS SigV4 is an example of request signing, where a client computes a signature from its secret, and it does not work with an `environment_variable` vault credential in Claude Managed Agents (beta). That credential type stores an opaque placeholder in the sandbox and substitutes the true secret only at egress. The signing step runs earlier, inside the sandbox, so the client calculates its signature from the placeholder and the result is invalid. Any client that derives a request signature from the secret has the same problem.